**Q: Our platform team has a long list of workflows we'd like to pre-approve for Claude Tag in Slack. Is there a cap on how many auto mode allow rules we can write, or how long they can be?**

Yes to both. Each scope in Claude Tag (a channel, a workspace, or the organization-wide **Slack** page) holds up to 50 auto mode allow rules, and a single rule can be up to 1,024 characters long. Every rule is one plain sentence that pre-approves an action so the permission checker doesn't stop it. Since those actions then run without anyone approving them in the moment, use the space to specify the tool, the action, and the environment the rule allows.